`anthropic-beta: efs-2026-10-01` is the beta header for Enterprise Frontier Safeguards (EFS) requests to the Claude Platform Admin API. The header name is `anthropic-beta`, and the value is `efs-2026-10-01`. EFS is in beta, and the requests that set up customer-owned storage on Google Cloud Storage are examples of calls that carry this header. Customer-owned storage holds a workspace's Sealed Safety Data in a bucket in your own cloud account. With cURL, you write the header on each setup request yourself:

```
anthropic-beta: efs-2026-10-01
```